**Does Ruby need a wrapper class to send Claude a raw JSON schema?**

It does not. A Ruby application that already holds its schema as a hash can place it straight into the request. Claude's structured outputs feature then makes the response conform to that schema. The hash must set `additionalProperties` to `false` on each object and omit unsupported features, which return a 400 error.

```ruby
schema = {
  type: "object",
  properties: { urgent: { type: "boolean" } },
  required: ["urgent"],
  additionalProperties: false
}

response = client.messages.create(
  model: Anthropic::Model::CLAUDE_OPUS_5_6,
  max_tokens: 1024,
  messages: [{ role: "user", content: "Is this urgent? The site is down." }],
  output_config: { format: { type: "json_schema", schema: schema } }
)
```

The Claude Ruby SDK parameter that receives these nested hashes is `output_config:`.